Two weeks into his first job, Dele opens a pull request and has three worries. He does not understand how one module connects to another, he is unsure whether his changes are any good, and a function he touched needs tidying.

His team's repository uses Claude Code Action, which lets Claude help with all three. As an interactive code assistant, Claude can answer questions about code, architecture and programming. For code review, it analyzes pull request changes and suggests improvements. For implementation, it can carry out simple fixes, refactoring and even new features. The action works with GitHub comments and PR reviews, so Dele can ask about the module, read suggestions on his changes and request the refactoring on the pull request itself.